Claude Tag became about 30% better at knowing when to respond in Slack and when to stay quiet, according to Anthropic. The figure comes from the Claude changelog entry of August 13, 2026, which announced a beta update for Team and Enterprise accounts. In that update, Claude Tag began using context from the entire channel, its memory, and standing instructions, in place of judging each message on its own.